The command channel in the Zoom Video SDK does not replay history, according to the Video SDK web troubleshooting guide in the partner-built Zoom plugin (anthropics/knowledge-work-plugins). In custom waiting room flows, this channel carries the transfer message that moves a customer from the waiting session to the main session. A customer who was not yet fully in the waiting session when that message went out misses it, because the channel does not deliver earlier messages to someone who arrives later.